**Design note: which ID comes first in beta organization calls (TypeScript)**

A wrapper around the Anthropic TypeScript SDK's beta organization methods has to handle several call signatures. Claude Code managed settings and Claude Tag bundle credentials show four of them.

**No ID.** Managed settings live at `client.beta.organization.claudeCode.managedSettings`, whose sub-resources `configuration`, `rbacGroups` and `rbacGroupDefault` map to paths under `/v1/organizations/claude_code/managed_settings/`. The `configuration` resource takes parameters only: `retrieve({ ...params })` is GET and `update({ ...params })` is POST on /v1/organizations/claude_code/managed_settings/configuration. Each returns `BetaClaudeCodeManagedSettingsConfiguration`.

**The item's ID.** Settings for one RBAC (role-based access control) group are addressed by `rbacGroupID`. `rbacGroups.retrieve(rbacGroupID, { ...params })` returns `BetaClaudeCodeRBACGroupManagedSettings`, and `rbacGroups.delete(rbacGroupID, { ...params })` returns `BetaDeletedClaudeCodeRBACGroupManagedSettings`. They are GET and DELETE on /v1/organizations/claude_code/managed_settings/rbac_groups/{rbac_group_id}.

**The parent's ID.** Under `client.beta.organization.claudeTag.bundles.credentials`, calls on the whole collection name the bundle. `create(bundleID, { ...params })` adds a credential and returns `BetaClaudeTagBundleCredential`, and `list(bundleID, { ...params })` returns `BetaClaudeTagBundleCredentialsPageCursor`. They are POST and GET on /v1/organizations/claude_tag/bundles/{bundle_id}/credentials.

**The child's ID on a two-ID path.** The path /v1/organizations/claude_tag/bundles/{bundle_id}/credentials/{credential_id} contains two identifiers, and the positional argument is `credentialID`, not `bundleID`. That applies to `retrieve` (GET) and `update` (POST), which return `BetaClaudeTagBundleCredential`, and to `delete` (DELETE), which returns `BetaClaudeTagDeletedBundleCredential`.

```ts
const creds = client.beta.organization.claudeTag.bundles.credentials;

await creds.list(bundleID, { ...params });
await creds.retrieve(credentialID, { ...params });
await creds.delete(credentialID, { ...params });
```